Samuel is hand-writing a validator for messages that pass through his company's Model Context Protocol (MCP) gateway. His first draft treats the parameter object the same way on every notification, and he can't decide whether a missing one is an error.

The answer in the MCP 2026-07-28 schema depends on the method:

| Method | `params` | Type |
|---|---|---|
| `notifications/prompts/list_changed` | optional | `NotificationParams` |
| `notifications/resources/list_changed` | optional | `NotificationParams` |
| `notifications/resources/updated` | required | `ResourceUpdatedNotificationParams` |
| `notifications/subscriptions/acknowledged` | required | `SubscriptionsAcknowledgedNotificationParams` |

The two required types each hold a required field. An update has `uri`, the URI of the changed resource. An acknowledgment has `notifications`, the set of notification types the server agreed to honor. Samuel therefore marks `params` as optional in his schema check for the two list-changed methods, and he rejects an update or an acknowledgment that arrives without it.